Two kinds of material reach a climbing gym's route-setting app. Wall diagrams arrive as PDFs saved on the server, while setters' comments exist only as text in a Ruby variable. The developer was about to write one upload helper for each.

In the Anthropic Ruby SDK, one class covers both. `Anthropic::FilePart` wraps whatever is passed through the `file:` argument of `client.files.upload`, the upload method of the Claude Files API. It accepts either a `Pathname` for a file on disk or content already held in memory.

```ruby
require "pathname"

client.files.upload(
  file: Anthropic::FilePart.new(Pathname("wall.pdf"), content_type: "application/pdf")
)

client.files.upload(
  file: Anthropic::FilePart.new(comments, filename: "comments.txt", content_type: "text/plain")
)
```

The `Pathname` matters for the disk case, because a plain `String` is uploaded as contents and is not opened as a path. Both calls need SDK 1.64.0 or later and no beta header.